Priya builds an agent that helps a logistics team reconcile shipping records. It has two separate faults. On Monday it worked out how one carrier formats its invoices, and on Tuesday it had to work that out again. On long jobs, it also runs out of room partway through.

The Claude Cookbook notebook "Memory & context management with Claude Sonnet 4.6", published May 22, 2025, treats exactly this pair of problems: agents lose learned patterns between conversations, and their context windows fill up during extended interactions. Each problem gets its own fix. For the forgetting, Priya adds Claude's memory tool (`memory_20250818`), which lets Claude write down what it learns for later conversations. For the overflow, she uses context editing, which manages the context automatically, for example by clearing old tool results with `clear_tool_uses_20250919`.